**One changed character means a new subagent run**

Rewording a subtask, even slightly, causes Anthropic's Python orchestration mode example (Claude API) to run a subagent again instead of reusing a saved result. Saved results are indexed by a hash of the prompt text, and only an identical prompt produces the same index:

```python
key = hashlib.sha256(prompt.encode()).hexdigest()
```

When the text does match, stderr shows `[journal] cache hit for` followed by the key's leading 12 characters, the earlier result comes back, and the `compute()` callable that would do the work is skipped. This logic belongs to the helper `journaled(prompt, compute)`.